An attempt to archive a workspace through the Claude API may fail with HTTP status 409 instead of returning the workspace. To identify the error, a client reads `error.details.error_code` in the response body. For the beta Archive Workspace endpoint, the code listed with status 409 is `storage_attached_during_archive`.